A namespace cleanup at a print-on-demand shop deleted the Secret with the certificates for Claude's connector to the order queue. The team signs with its own authority and deploys through Argo CD. Syncing again doesn't bring the Secret back.

In this Claude Enterprise MCP tunnel stack, `setup.skip` is `true`, so the setup component that created the Secret no longer runs. The fix is one full sync with this value, followed by setting it back to `true`:

```yaml
setup:
  skip: false
```

With your own CA on Argo CD, four cases call for that single run:

- The Secret that the setup component created is lost, as here.
- The CA is new, at the sync that replaces your own CA.
- The cluster is new.
- The tunnel ID or domain is new, at the sync that corrects a wrong MCP tunnel domain or ID.